**Claude Code ran `cd` and my direnv variables went stale. Which hook fixes that?**

And is it the same hook when I run `/add-dir`?

**Answer:** `CwdChanged` handles the first case. This hook event fires when the working directory changes, for example when Claude executes `cd`, and it suits reactive environment management with tools like direnv:

```json
{
  "hooks": {
    "CwdChanged": [
      {
        "hooks": [
          {
            "type": "command",
            "command": "direnv export bash > \"$CLAUDE_ENV_FILE\""
          }
        ]
      }
    ]
  }
}
```

Claude Code runs `CLAUDE_ENV_FILE` as a script preamble before each Bash command. Run `direnv allow` once in every directory that has an `.envrc`.

Adding a directory has its own event, `DirectoryAdded`. It fires when a working directory is added mid-session through `/add-dir` or the SDK `register_repo_root` control request.